**Why an unattended device doesn't use up an SSH host's limit**

A user can walk away from a device for hours, and as long as Claude Desktop remains connected to the SSH host, none of that time brings the Claude Code engines closer to being stopped. If the device sleeps and later wakes and reconnects, the time already counted is discarded and counting begins again. This is how the count toward the host's unattended time limit behaves; Linux hosts set the limit in `/etc/claude-desktop-ssh/settings.json`, and it requires Claude Desktop 6.6395.0 or later.